OAuth tokens for a Model Context Protocol (MCP) server need encrypted storage in self-hosted Claude Managed Agents. A server that has neither an encryption key nor a secret manager rejects the credential meant to hold them. Installing with Kubernetes or with Docker Compose satisfies the requirement, since both set the key. The tokens belong in a vault credential of the kind called `mcp_oauth`.